**Q: I'm new to the RBAC Roles API and writing a parser. What does a single permission entry look like?**

Each item in `data` from the Claude API's List RBAC Role Permissions endpoint (beta, Claude Enterprise organizations only) is a `BetaRBACRolePermission` with three fields. `type` is always `"rbac_role_permission"`. `action` is a string naming the action the role is granted on the resource. `resource` describes what the permission applies to.

```json
{
  "action": "use",
  "resource": {
    "organization_id": "3c4f5e6d-7a8b-49c0-9d1e-2f3a4b5c6d7e",
    "type": "organization"
  },
  "type": "rbac_role_permission"
}
```

The set of possible `action` values follows the kind of resource, so have your parser read the resource's kind first and interpret `action` in light of it.